**Deployment `budget`: copied to each fired session**

The `budget` on a Claude Managed Agents deployment (beta, header `managed-agents-2026-04-01`) is copied onto every session that the deployment fires. With the value below, each of those sessions receives a $25.00 cap, since `amount` is in cents.

```json
"budget": {
  "type": "limit",
  "max_list_cost": { "amount": "2500", "currency": "USD" }
}
```

Its rules are looser than those of a session's own budget, which is create-only. A deployment that has no budget can be given one, and a cleared budget can be added again.